**Assuming an unrelated role can be enough**

Imagine a principal that may assume just one IAM role in account `123456789012`, a role never meant for Claude API work. It can still get a federated Anthropic token if a Workload Identity Federation rule accepts all roles in the account. The setting that produces this exposure is a `subject_prefix` of `arn:aws:iam::123456789012:role/*`, whose trailing `*` matches each role there and extends access to anyone who can assume one.